# Choosing how much to quiet Claude Tag in Slack

Claude Tag, which is Claude working inside Slack, can reply to messages nobody tagged it in. When it speaks up too often, match the fix to the size of the problem.

| Your situation | What to do | Reach |
| :- | :- | :- |
| One busy thread is the noise | Post `@Claude only respond when I @-mention you` in that thread | Claude stops following the thread, and the rest of the channel is unaffected |
| You want a thread fully silent | Use the `!mute` command in the thread | That thread only |
| Unprompted replies across the channel are unwanted | Set **How Claude participates** to **Only when @-mentioned** | Everyone in the channel |
| Claude shouldn't be in the channel at all | Run `/remove @Claude` | Claude can no longer read or post there |

The `!mute` command works on one thread at a time and has no effect at a channel's top level, so it can't quiet a channel. To undo it, send `@Claude !unmute` or an @-mention that carries a request.

The channel option can be set from Slack:

```text
@Claude only respond in this channel when someone @-mentions you directly.
```

Claude confirms the change, which applies to the whole channel rather than only to you. Threads Claude has already joined keep forwarding replies, so quiet each one from inside the thread. This option also ends private suggestions, the cards Claude posts in a thread that only one person can see, for everyone in that channel.

Removal is the step for when quieting isn't enough. Any member can run `/remove @Claude` unless the Slack admin restricts the command, and admins have further options, up to removing Claude from the workspace.